**Lecture notes: predicting an IAM action from a Claude Platform on AWS route**

Claude Platform on AWS checks each API request against an AWS IAM action in the `aws-external-anthropic` namespace. Two rules predict many of the action names, and two cases have to be memorized.

**Rule 1: the top-level pattern.** Under `/v1/environments`, `/v1/vaults` and `/v1/memory_stores`, the method and path select the verb.

| Request | Verb | Example |
| --- | --- | --- |
| `POST` on the collection | Create | `CreateEnvironment` |
| `GET` on the collection | List | `ListVaults` |
| `GET /{id}` | Get | `GetMemoryStore` |
| `POST /{id}` | Update | `UpdateEnvironment` |
| `POST /{id}/archive` | Archive | `ArchiveMemoryStore` |
| `DELETE /{id}` | Delete | `DeleteVault` |

Archive and Delete are distinct actions, so either can be granted without the other.

**Rule 2: nested routes.** Sub-resources of sessions, vaults and memory stores define no actions. Their `GET` routes map to `GetSession`, `GetVault` or `GetMemoryStore`, and their `POST` and `DELETE` routes map to `UpdateSession`, `UpdateVault` or `UpdateMemoryStore`.

**Case to memorize: environment work.** Rule 2 does not extend to environments. `GetEnvironment` handles `GET /v1/environments/{id}/work`, `/work/{work_id}` and `/work/stats`. A separate action, `ProcessEnvironmentWork`, handles `POST /v1/environments/{id}/work/{work_id}`, its `/ack`, `/heartbeat` and `/stop` routes, and also `GET /v1/environments/{id}/work/poll` despite the method.

**Case to memorize: analytics.** `GET /v1/organizations/analytics/usage` takes `ListAccountUsage`, and `GET /v1/organizations/analytics/cost` takes `ListAccountCost`. In CloudTrail these two are Data events, unlike the workspace routes under the same `/v1/organizations` prefix, which are Management events.